An accountant has a long PDF open with Claude. She wants to look up a phrase, step to a particular match, enlarge some fine print and then complete a couple of named boxes. The `interact` tool of the view-pdf skill, in Anthropic's pdf-viewer plugin, offers five navigation actions: `navigate` takes a page, `search` takes a query, `find` takes a query and works silently, `search_navigate` takes a matchIndex, and `zoom` takes a scale from 0.5 to 3.0. Her lookup uses `search`, the jump to a chosen match uses `search_navigate`, and the fine print needs `zoom` at a scale no higher than 3.0. The boxes are handled by the form action `fill_form`, which fills named fields given in this shape:

```
fields: [{name, value}, ...]
```